**Porting a browser agent from the Claude API to Bedrock**

An agent built on Claude Sonnet 5.6, Opus 5.6, Mythos 5.2 or Fable 5.2 needs another model when it moves to Amazon Bedrock, as distinct from the separately listed bedrock-runtime. The Messages API choices there are Claude Haiku 5.5, Sonnet 5, Sonnet 5.5, Opus 4.8, Opus 5, Opus 5.5, Mythos 5, Fable 5, Mythos 5.1 and Fable 5.1. That shorter set is Amazon Bedrock's support for the browser use tool, `browser_toolset_20260801`.